Partner Skills is a heading in the README of Anthropic's anthropics/skills repository. There Anthropic says that skills are "a great way to teach Claude how to get better at using specific pieces of software" and that it may highlight some example skills from partners as it sees them. The partner listed is Notion, with a link to "Notion Skills for Claude."